**Experienced with Purview, new to Inference hooks. Is a MIP label in the file frame something Anthropic has authenticated?**

It isn't. The `sensitivity_labels` object in an Inference hooks file frame reports what the file says and nothing more. A Microsoft Purview label is only text inside the file, so anyone who can edit the file can change the label or remove it before uploading.

That cuts both ways for your rules. A `label_id` you regard as harmless may have been put there by whoever edited the file, and `found` with an empty `labels` list may describe a document whose label was stripped. Treat labels as untrusted input, like the rest of the file frame. These frames reach Claude Enterprise organizations that have **Check files** on, and file checks are in beta.